An AI radio station whose listeners make music with the ElevenLabs API and collect royalties on plays was under construction by one user when Anthropic published its customer case study. Another user, lacking any engineering background, had built a way to make friends around Philadelphia and named it The Collective. For finding thousands of hard-to-find French TV films by voice, film director Laurent had launched a streaming app called Telefan. All three were made on Anything, a platform whose agent runs on Claude.